Access Transparency stops at platforms that a partner operates. Amazon Bedrock and Claude Models on Google Cloud (Google managed) are both partner-operated, so the feature, which records human views of customer content by Anthropic personnel, does not cover them. Customers there should refer to those platforms' transparency controls. The Google managed offering is distinct from Claude Models on Google Cloud (Anthropic managed), where the feature can turn on for a workspace.